# Design note: three places a Claude Code session can stall

A Claude Code session can be left waiting on its terminal, on an MCP (Model Context Protocol) server, or on a request that keeps timing out. Each case has its own environment variable.

**The terminal stops reading.** A paused tmux control-mode pane or a stalled SSH connection can stop consuming output and freeze Claude Code mid-session. `CLAUDE_CODE_NONBLOCKING_STDOUT=1` prevents that by sending terminal output through a second file descriptor that doesn't block. It needs v2.1.261 or later and takes effect on macOS, Linux, and WSL when stdout is a terminal.

**An MCP server goes quiet.** `CLAUDE_CODE_MCP_TOOL_IDLE_TIMEOUT`, from v2.1.187, measures silence in milliseconds. Once a server has produced no response and no progress notification for that span, the tool call ends with an error rather than running out the overall `MCP_TOOL_TIMEOUT`. It applies to HTTP, SSE, WebSocket, claude.ai connector, and stdio servers, though stdio servers were exempt before v2.1.203. IDE servers and SDK in-process servers aren't subject to it. Left unset, the window is 5 minutes (300000) for network servers and 30 minutes (1800000) for stdio servers. The floor is one second, the ceiling is the effective `MCP_TOOL_TIMEOUT`, and `0` disables the check.

**A non-streaming request times out.** `CLAUDE_CODE_NONSTREAMING_TIMEOUT_RETRIES`, from v2.1.285, limits the number of re-sends. Choosing `0` means the request fails at its first timeout.

A configuration for a remote Linux session addresses all three:

```bash
export CLAUDE_CODE_NONBLOCKING_STDOUT=1
export CLAUDE_CODE_MCP_TOOL_IDLE_TIMEOUT="120000"
export CLAUDE_CODE_NONSTREAMING_TIMEOUT_RETRIES=1
claude
```

Here a silent MCP server gets two minutes, and a timed-out non-streaming request is re-sent at most once.